The `terminal_type` dimension in Claude Code Analytics API records names the terminal or environment in which Claude Code was used, with `vscode`, `iTerm.app` and `tmux` as example values. A second dimension, `is_remote`, is a true-or-false flag: `true` marks usage from remote Claude Code sessions and `false` marks usage from local sessions. Local work done in `iTerm.app` would be described by this pair of fields:

```json
"terminal_type": "iTerm.app",
"is_remote": false
```